**Worked example: a segment of inactive users in Customer.io**

A marketer has connected the Customer.io connector from the Claude marketplace and types one of the prompts that its listing suggests: "Build a segment of users inactive for 90 days."

The request is an audience definition in plain English, and creating segments from such definitions is one of the things Claude can do with the connector. Segment conditions are among the complex tasks for which the connector supplies guidance, alongside automation wiring and email design. That guidance comes from skills kept current on the server, reached with `cio_skills_list` and `cio_skills_read`, and from schema lookup with `cio_schema`. It is scoped to the plan on the marketer's account.

Creating the segment changes the workspace, so the listing's safeguards for writes apply. The marketer can have the write previewed with a dry run first. As the listing describes it, Claude states which account and workspace it will change and holds off until the marketer says yes, and it does the same before any delete. A call whose names don't match is refused by the server.

With the segment in place, the marketer might continue with another suggested prompt, "Draft a re-engagement email and QA it." The remaining two suggestions are "Analyze last month's welcome automation performance" and "Why did deliveries drop this week?" The same connection also lets Claude build and edit automations (campaigns), broadcasts, and newsletters, and inspect or update customer profiles and attributes.